One new pod coming up doesn't finish a connect token rollout for a Claude Enterprise MCP tunnel on Helm. After applying the change that deploys the replacement for a leaked token, keep waiting while any old pod remains, and keep waiting while any new pod hasn't connected to Anthropic. Kubernetes reports that connection for you through pod status: on a Helm install of the tunnel, a connected pod shows as Ready.